Rafael supervises shifts at a warehouse, where a mention group in a Zoom chat channel covers the night crew. He asks a colleague for a tiny app that does one thing: show who is currently in that group.

The narrowest match among Zoom's classic OAuth scopes, the named permissions an app requests, is `chat_channel:read:member`. Its description is "View team chat channels as a member". In the reference file `skills/oauth/references/classic-scopes.md`, part of the Zoom plugin in Anthropic's knowledge-work-plugins repository, this scope has a single associated API: List the members of a mention group.

That one call is all Rafael's app makes, so his colleague requests `chat_channel:read:member`. If the app later had to get a channel or list channel members, this scope would not list those calls, whereas `chat_channel:read` lists both alongside the mention group call.